**Project knowledge in Claude**

Project knowledge is the set of documents uploaded to a Claude project, which is a self-contained workspace with its own chats and settings. Each time a user chats with Claude inside that project, Claude automatically considers this knowledge alongside the prompt. The added context lets Claude give more informed, project-specific responses that align with a team's goals, terminology and background.